Prototyping a code-repair workflow, Ines sees only the agent's final answer. She can't tell which commands it ran or where it went wrong, so tuning her prompt is slow.

Streaming in Claude Managed Agents suits this stage. Every tool call, partial message and state transition of a session (one agent run) arrives as soon as the server emits it. In the Python SDK she opens the stream first and sends inside it, since sending earlier risks losing events:

```python
with client.beta.sessions.events.stream(session.id) as stream:
    client.beta.sessions.events.send(session_id=session.id, events=[...])
    for ev in stream:
        match ev.type:
            case "agent.tool_use":
                print(f"\n[{ev.name}]")
            case "session.status_idle" if ev.stop_reason and ev.stop_reason.type == "end_turn":
                break
            case "session.status_terminated":
                break
```

The cost is a long-lived server-sent events (SSE) connection, which her process has to hold open for the duration of the turn.